Anthropic's forward deployed engineering (FDE) team argues that a repeatable process is as valuable an output as the agent itself. In its account, the production agent is just one output. The others are use case prioritization checkpoints, MCP (Model Context Protocol) servers, an agent runtime, an eval suite, an acceptance criteria framework, runbooks, and a team that has been through the loop once and has a deeper understanding of the agent build methodology.